**Reading raw YUV420 frames with the Zoom Video SDK on Windows**

To process video frames directly, a Windows app writes a class that implements `IZoomVideoSDKRawDataPipeDelegate` and overrides the callback `onRawDataFrameReceived(YUVRawDataI420* data)`. Inside it, `GetStreamWidth()` and `GetStreamHeight()` give the frame size, while `GetYBuffer()`, `GetUBuffer()` and `GetVBuffer()` return the three planes of the YUV420 image. Handling resolution and rotation is part of the same job. The official Zoom sample that shows all of this is VSDK_getRawVideo, as described in the Zoom plugin for Claude.